Claude Tag's Datadog connector works by calling Datadog's HTTP API. It is not an MCP (Model Context Protocol) server, and it is not the personal claude.ai connector that a member might have. The connector is set up in the Claude Tag admin settings with Claude's own Datadog credential, and its requests go to the API host of the selected Datadog site, such as `api.datadoghq.com` for US1.